**Checking whether a Claude message batch has finished**

Because the Message Batches API processes Messages requests asynchronously, a program that submitted a batch has to ask again later to learn how far it has come. It does so by passing the batch's ID to the API, receiving an up-to-date batch object, and looking at that object's `processing_status` value. In the Claude Cookbook's Python tutorial of October 8, 2024, the beta-namespace SDK method for this lookup is `client.beta.messages.batches.retrieve`.

```python
import anthropic

client = anthropic.Anthropic()

def current_status(batch_id):
    batch = client.beta.messages.batches.retrieve(batch_id)
    return batch.processing_status
```